The Claude for Legal `privacy-legal` plugin applies three safeguards, according to its README. Citations are tagged by source, so a user can tell which ones came from a research tool and which ones need checking. Privilege markers are applied conservatively so that nothing is waived by accident. Consequential actions, which the README lists as filing, sending and executing, are gated behind explicit confirmation.